The tag lookup that Claude Code (v2.1.323 or later) performs for an earlier compatible plugin release tries up to five tags, starting from the highest. It runs when the user's Claude Code version is outside the newest release's `engines` range, the versions that release supports. Pre-release versions are skipped, as are tags at or above the version of the out-of-range release. Authors should keep a compatible release among their five highest tags and increment `version` in `plugin.json` whenever the range changes.